**Can Claude's script drive a browser, a computer or an MCP tool?**

A developer on the Claude API might want Claude to loop over browser actions, computer actions or MCP connector tools inside one script. None of these can be invoked from code execution. `browser_toolset_20260801` (browser use) and `computer_toolset_20260801` (computer use) take nothing but `"direct"` in `allowed_callers`, the field naming a tool's permitted callers. Tools that arrive through an MCP connector are also unavailable to running code. These are the tool restrictions of programmatic tool calling, the feature that lets Claude's code invoke tools and that needs `code_execution_20260120` or a later code execution tool version.